# Two Claude Code switches and their exceptions in attached sessions

A Claude Code session can be started in the terminal or attached to from agent view. Two Boolean keys in the global config file `~/.claude.json` are on by default, and each leaves some behavior in place for attached sessions after it is turned off.

## The left arrow: `leftArrowOpensAgents`

In a session started in the terminal, pressing `←` while the prompt is empty sends the session to the background and opens agent view. The key `leftArrowOpensAgents`, default `true`, governs this shortcut, and `/config` lists it as **← opens agents** when agent view is available. A value of `false` disables the shortcut. It does not affect detaching: in a session attached to from agent view, `←` on an empty prompt still detaches.

## The footer badge: `prStatusFooterEnabled`

When the current branch has an open pull request or merge request, Claude Code can show a badge for it in the prompt footer, and a colored underline on the badge conveys its status. The key `prStatusFooterEnabled`, default `true`, controls it under the `/config` label **Show PR status footer**. A value of `false` goes further than hiding the badge, because Claude Code also skips the footer's pull request and merge request check. An attached session may still display a plain link to a pull request that is linked to it.

## Turning both off

```json
{
  "leftArrowOpensAgents": false,
  "prStatusFooterEnabled": false
}
```

| Key set to `false` | Turned off | Remains in an attached session |
| :- | :- | :- |
| `leftArrowOpensAgents` | `←` backgrounding the session and opening agent view | `←` detaches |
| `prStatusFooterEnabled` | Footer check and status badge | Possible plain link to a linked pull request |